`CMA_with_mongodb_atlas.ipynb` is a Claude Managed Agents notebook in Anthropic's claude-cookbooks repository that grounds a fraud-review agent in MongoDB Atlas retrieval. Its approximate runtime is 4 minutes. The notebook's sample data sits in the `mongodb_on_cma/` fixture under `managed_agents/example_data/`, in a file called `seed_transactions.jsonl`. That file holds 20 fraud-review transactions, one per line, with precomputed 1024-dimension embeddings.